The rewind menu in Claude Code lets you pick an earlier point in the conversation to go back to, undoing the file changes Claude made along the way. It opens in two ways: press Esc twice, or type `/rewind`. Once the menu is open, choose the point just before things went wrong, and Claude Code rolls back to it.